`input_tokens` and `output_tokens` are figures found in `message.usage`, the response property through which the Anthropic TypeScript SDK shows the exact usage of a given Claude API request. After awaiting `client.messages.create()` into a variable named `message`, log the property:

```typescript
console.log(message.usage);
// { input_tokens: 25, output_tokens: 13 }
```

The numbers 25 and 13 are sample output, and each response reports the counts for its own request.